An agent named after an unreleased board game handles playtest notes for a tabletop publisher. Seeing identifier headers on its model calls, a curious developer asks whether the game's title can be read out of those values.

It can't. With the Claude API answering model calls, a self-hosted Claude Managed Agents server sends up to three headers: `anthropic-managed-agents-session-id`, `anthropic-managed-agents-agent-id`, and `anthropic-managed-agents-environment-id`. The IDs in them are generated by the server and hold no name and no content.

They aren't empty of information, though. Each ID encodes the time when the server created it. The headers also let Anthropic attribute usage to a session, an agent, or an environment, and no setting turns them off. Separately from the headers, the call itself carries the conversation so far, so a title mentioned in a prompt does reach the Claude API.